**`rag_classify`: retrieval-augmented ticket classification**

`rag_classify` is the Python function in the Claude Cookbook guide "Classification with Claude" that adds retrieval-augmented generation (RAG) to a simple classifier running on Claude Haiku 5.5. It works in three steps. First, it asks `vectordb`, a store of embedded training tickets, for the 5 most semantically similar examples to the new ticket `X`. Second, it formats them as few-shot XML examples. Third, it injects them into the prompt before asking Claude for a category. The first two steps open the function:

```python
def rag_classify(X):
    rag = vectordb.search(X, 5)
    rag_string = ""
    for example in rag:
        rag_string += textwrap.dedent(f"""
            <example>
            <query>
            "{example["metadata"]["text"]}"
            </query>
            <label>
            {example["metadata"]["label"]}
            </label>
            </example>
            """)
```